**Flipping the sort direction in the middle of a session listing**

Switching from newest-first to oldest-first partway through a Claude Managed Agents (beta) session listing fails with a 400 error if the request still carries a cursor from the earlier direction. The opaque cursors passed as `page` to `GET /v1/sessions` remember how their originating request was sorted. To change direction, make the request without the old cursor. The parameter involved is `order`: `asc` sorts by ascending creation time, and `desc`, the default, sorts by descending creation time.